Dana manages a customer support team and has noticed that her agents write stiffly in chat and loosely in formal emails. She wants something that says both who the company sounds like and how that changes with the situation.

Running `/brand-voice:generate-guidelines` from Tribe AI's Brand Voice plugin in Claude Cowork gives her both. After the sources are classified and analyzed, the command tells Claude to synthesize the findings into unified guidelines containing two specific structures. The first is a "We Are / We Are Not" table, which pairs what the brand's voice is with what it is not. The second is a tone-by-context matrix, which sets out tone for different contexts. Both sit in one set of guidelines drawn from all the sources she provided.